The `siege` skill belongs to the math-proof plugin in Anthropic's claude-plugins-official GitHub repository. It is a Claude Code skill that works on one hard mathematics problem in rounds. In every round a judge writes a few self-contained questions, independent workers answer them, and the judge keeps a ledger recording what is proved, refuted and open. This continues until the judge concludes or the rounds run out. According to the skill's description, a run takes hours and dozens of worker runs.